The `investigation-add` skill of Anthropic's employment-legal plugin (Employment Counsel, in anthropics/claude-for-legal) adds data to an open investigation log, and its instructions begin with two loading steps. Claude is told first to load the plugin's configuration file:

```
~/.claude/plugins/config/claude-for-legal/employment-legal/CLAUDE.md
```

Second, Claude is told to load the `internal-investigation` reference skill and run its Mode 2, which is labeled "Add data".